**`toolName` and `ruleContent` in Claude Code permission update entries**

`toolName` and `ruleContent` are the keys of a permission rule written as an object, the form used in the `rules` array of a Claude Code permission update entry (which a `PermissionRequest` hook returns in `updatedPermissions`). `toolName` holds the tool's name and `ruleContent` holds any specifier. The rule `Bash(npm test)` becomes:

```json
{ "toolName": "Bash", "ruleContent": "npm test" }
```

Both `Bash` and `Bash(*)` match the whole tool, so either one is written as:

```json
{ "toolName": "Bash" }
```